# Three Chronology Formats Compared

Anthropic's claude-for-legal repository includes a litigation-legal plugin whose `/chronology` skill can write a timeline in three formats. Its argument hint shows the choices:

```
[slug] [--format=working|sof|witness-[name]]
```

Events carry a significance tag (🔴 Key, 🟡 Relevant, ⚪ Background). Under the `B-mixed` privilege posture, entries can also carry a 🔒 privilege flag.

| | Working | Statement of facts (SoF) | Witness-specific |
|---|---|---|---|
| When produced | By default | On request | On request |
| Events kept | Complete set | 🔴 and relevant 🟡 only | Those where a named witness is sender, recipient, attendee or subject |
| Use | Reference document counsel works from | Skeleton for a brief's fact section | Witness prep |

The **working chronology** is complete, tagged and annotated. It is written to `~/.claude/plugins/config/claude-for-legal/litigation-legal/matters/[slug]/chronology.md`.

The **SoF variant** is prose in chronological narrative order. Each paragraph handles one event or a tightly linked cluster and includes record citations. Because it is intended for eventual external use, it has a privilege filter: when `privilege_posture == B-mixed`, entries marked 🔒-flagged or 🔒-review are left out by default, since they don't belong there until counsel confirms privilege status. A user who wants them anyway must give an explicit `--include-flagged` acknowledgment, which is captured in the output header as a permanent record.

The **witness-specific variant** selects by a person's involvement in each event. It helps reconstruct what that witness knew, and when.